"Worked" and "failed" are the only two columns in the tracking table of a knitting-pattern marketplace, which has Claude draft pattern summaries in bulk. Some patterns land in "failed" with no hint about what to do next.

A request in a Message Batches API batch finishes in one of four ways, and the table needs a column value for each. In the Anthropic Python SDK the value is read from `result.result.type`:

- `"succeeded"`: a message is available at `result.result.message`.
- `"errored"`: either a validation error, which needs a fix before retrying, or a server error, which is safe to retry.
- `"canceled"`: the request was canceled.
- `"expired"`: the request has to be resubmitted.

```python
for result in client.messages.batches.results(message_batch.id):
    print(result.custom_id, result.result.type)
```

Storing that string beside each pattern's `custom_id`, the label assigned at submission, tells the team which action each row needs.